Webhook endpoint registration for Claude Managed Agents (beta) happens in the Claude Console. Open the Webhooks page at `platform.claude.com/settings/webhooks?workspace=default`, then use the workspace picker to select the workspace you want. An endpoint is the destination that Anthropic notifies about major state changes, such as a session going idle, and every endpoint belongs to exactly one workspace.